Margins are thin for a language flashcard app, so its developer looks for the cheapest way to run Claude Opus 5. The first idea is to switch off the reasoning the model does before it answers.

Lowering effort is the better cost control. Claude Opus 5 thinks by default, and with thinking disabled two artifacts can occasionally reach the visible output: tool calls written as plain text, and internal XML tags. The primary mitigation for both is to leave thinking enabled and cut tokens through the effort parameter, which governs how much the model thinks.

Quality points the same way. For most tasks, Claude Opus 5 with thinking enabled at `low` effort performs better than with thinking disabled at similar cost. The flashcard app can therefore keep thinking on and select a lower effort level such as `low`.